Nothing failed when Diego tested his invoice assistant on Claude Haiku 4.5. He had marked a short instruction block for reuse, the Claude API answered normally, and no warning appeared. Still, repeated requests seemed no faster, and he could not tell whether anything had been stored.

Prompt caching has a minimum content length that depends on the model, 4,096 tokens for Claude Haiku 4.5. Content under the minimum is simply processed without caching, and no error comes back, even when a block carries `cache_control` set to `{"type": "ephemeral"}`. The sign is in the response's `usage`, where both cache fields are 0:

```json
"usage": {
  "cache_creation_input_tokens": 0,
  "cache_read_input_tokens": 0
}
```

Diego finds these two zeros. The length counts all messages and blocks being cached together, and his total falls short.